**Finding the token-counting path at aiplatform.googleapis.com**

Developers used to the path `/v1/messages/count_tokens` will see a different shape when they count Claude input tokens through the Google managed route of Google Cloud. The URL runs through the project ID, `locations/global` and `publishers/anthropic/models`, and it receives a POST request:

```
POST https://aiplatform.googleapis.com/v1/projects/$ANTHROPIC_VERTEX_PROJECT_ID/locations/global/publishers/anthropic/models/count-tokens:rawPredict
```

On Google Cloud (Google managed), the final segment that reaches the Claude Token Count API is `count-tokens:rawPredict`.